**Why Claude can't use Chrome in some Claude Science chats**

If Claude won't use Chrome during a Claude Science conversation, look at which machines the chat has used. When the sole machine was attached through remote control, browser use stays blocked in that chat, even once the machine has been disconnected. The way around it is a separate chat, where you can ask for Claude in Chrome.